"Clicked." is what a model such as `claude-opus-5-6` reads after a custom browser driver completes a click, even though the driver returns no value. In Anthropic's beta browser toolset, the TypeScript return type is `Promise<void>` and the Python one is `None`. The driver learns what to click from `target` and which tab from `tab_id`, both on `BetaBrowserLeftClickInput`. The member is `left_click`, delegating here to `backend`, your own automation wrapper.

```typescript
protected override async left_click(
  ctx: BetaToolsetCallContext,
  input: BetaBrowserLeftClickInput
): Promise<void> {
  await this.backend.click(input.target, input.tab_id);
}
```